**Q: I spent a while setting up Claude Code in my terminal, with a CLAUDE.md, settings and a couple of MCP servers. If I switch to VS Code or the desktop app, do I have to redo it all?**

No. Claude Code runs on several surfaces (Terminal, VS Code, JetBrains, Desktop and Web), and every one of them connects to the same underlying Claude Code engine. Your repository's CLAUDE.md files, which hold the instructions Claude Code reads at the start of every session, work across all five. The same goes for your settings and your MCP servers, which use the Model Context Protocol to connect Claude Code to external data sources. You can move from the terminal to an IDE, the desktop app or the browser and keep that setup.